# How to complete the Foundation phase of a Claude for nonprofits rollout

Foundation is the first of four rollout phases for Claude for nonprofits, and it handles technical setup and access. These steps are for the administrator.

**1. Configure access.** Finish user management and technical configuration. This includes single sign-on (SSO), and Enterprise plans add SCIM. Getting started guides cover SSO, user management and technical configuration.

**2. Set policies.** Decide on data retention and sharing policies for the organization.

**3. Define success.** Choose success metrics, drawing on the usage analytics dashboard and on surveys.

**4. Plan the change.** Write a change management strategy, which is the plan for helping staff take up a new way of working, and give it success criteria. The course "Driving adoption at your organization" supplies change management templates that can be customized. Organizations on an Enterprise plan can also take "Deploying Claude Enterprise with confidence," a course on the five decisions that shape a rollout.

**5. Name a leader.** Pick an implementation leader and have that person complete adoption training.

**6. Open support channels.** Set up Slack or Teams channels and office hours, each with a designated owner.

**7. Talk about difficulties.** Acknowledge challenges early and keep communication open as the rollout proceeds.

For technical support along the way, bookmark the Claude help center.